**Limiting line length for Claude's replies in a wide terminal**

Open Claude Code in a wide terminal window, and every line of prose that Claude writes runs from one edge of the window to the other. Someone who would rather have that prose break at a fixed number of columns can cap it through Claude Code's settings. The setting that controls the wrap column for response prose is named `maxProseWidth`.